**Show me the before and after in Python for switching to the Google-operated Claude offering, global endpoint please.**

Before, with Claude Models on Google Cloud (Anthropic managed):

```python
from anthropic import AnthropicGoogleCloud

client = AnthropicGoogleCloud()
```

After, with Claude Models on Google Cloud (Google managed):

```python
from anthropic import AnthropicVertex

project_id = "MY_PROJECT_ID"
region = "global"

client = AnthropicVertex(project_id=project_id, region=region)
```

Both the import and the constructor call change. The new client receives your project ID and a region when it's created, so replace `MY_PROJECT_ID` with your own project ID. The value `"global"` selects the global endpoint. `AnthropicVertex` comes from the package installed with `pip install -U "anthropic[vertex]"`.